Every Friday, a project coordinator copies ticket statuses from the privacy team's system into the tracker that the rest of the company uses. The copying is slow, and he wonders whether Claude could take it over.

The DataGrail plugin in the Claude marketplace names this chore directly. Its listing says that it automates privacy operations tasks and gives two examples: data subject reporting, and syncing ticket status information into other project tools. The list of examples ends with "etc", so these two are illustrations and not the full set. The work runs as agentic workflows within Claude.

DataGrail's listing claims that this automation transforms privacy "into a connected, high-impact operational system." The coordinator starts from the plugin's listing page, where the "Add to Claude" link adds it.